**Next step for a Java team whose Claude spans print locally**

A team using the Anthropic Java SDK sees OpenTelemetry spans on the console and now wants them in its observability platform. The change is a swap of exporter, the component that sends spans out of the application: remove the console one and put in one aimed at the platform. That replacement is an OTLP exporter. For Java, OpenTelemetry documents the setup on its SDK configuration page. Teams working in Python, TypeScript, .NET, Go, PHP, Ruby or Rust make the same swap but follow the OpenTelemetry exporters page for their language.